# Code Review: Request Arguments in an Upgrade to the `anthropic` Python SDK 1.x

A pull request bumps the `anthropic` Python SDK from 0.x to 1.x. The reviewer's comments concern what the Claude API calls pass. The diff fragments show individual arguments, and `schema_format` stands for the project's existing format dict.

**Comment 1: sampling arguments.** The author proposed this:

```diff
- temperature=0.2,
+ extra_body={"temperature": 0.2},
```

`temperature`, `top_p` and `top_k` do have to come out of SDK calls on 1.x, but the default fix is deletion. Relocating one into `extra_body` is justified only when three conditions all hold: the upgraded code still sends API version `2023-06-01`, the call pins an older model, and it visibly depends on the setting. Nothing at this call site shows such a dependence, so remove the line.

**Comment 2: output format.** One call still passes a raw dict. Change it as follows, and do the same in helper methods:

```diff
- output_format=schema_format,
+ output_config={"format": schema_format},
```

The helper call elsewhere that passes a model class, `output_format=Model`, is correct as written. Please leave it alone.

**Comment 3: `compaction_control`.** This breaks on 1.x. The replacement is server-side compaction, so the call needs to move to that.

**Comment 4: the legacy module.** It still calls `completions.create` and builds prompts from `HUMAN_PROMPT` and `AI_PROMPT`. All three break on 1.x, and the module has to be ported to the Messages API. The port involves picking a model for those calls. Please name the chosen model in the pull request description so that the project's owner can confirm it.